zoom-chatbot-claude-sample (github.com/zoom/zoom-chatbot-claude-sample) is Zoom's AI-powered Team Chat chatbot that uses Anthropic's Claude for natural language responses. Its key features are Claude API integration, conversation history tracking, streaming responses (which are optional) and context management. The samples reference in the Zoom plugin, part of Anthropic's knowledge-work-plugins repository, recommends it for building AI assistants.